Before launching forty regional Slack channels, a restaurant chain's developer wants a script to apply the same Claude settings to each of them. He has the code outlined but doesn't know which credential to ask for, or whom to ask.

The script would call the Claude Tag API, whose `/v1/organizations/claude_tag/` endpoints read and change Claude Tag settings on Slack channels and workspaces. At its beta release on October 23, 2026, the API required an Admin API key. The organization's primary owner creates that key in claude.ai and gives it the `read:claude_tag` or `write:claude_tag` scope. Since this script changes settings, the developer asks the primary owner for a key with `write:claude_tag`.

Requests also carry the `experimental-claude-tag-2026-10-21` beta header. The API was released for Claude Enterprise organizations only, so a Claude Platform (Claude Console) organization cannot use it.